GC AI's survey of more than 100 active customers produced two results beyond time savings. It found a 14% reduction in outside counsel spend, meaning money paid to lawyers outside the company, which let teams handle more work internally. It also found 21% greater accuracy on legal tasks compared to general-purpose AI tools without legal workflow structuring. GC AI is a Claude-powered platform for in-house legal teams.